Couples using a wedding-site builder on Claude Sonnet 5 call the results "AI slop," the users' term for a generic machine-made look. The developer wants one fix for every site, without editing each request. A short directive in the system prompt steers Claude Sonnet 5 away from those patterns:

```text
<frontend_aesthetics>
NEVER use generic AI-generated aesthetics like overused font families (Inter, Roboto, Arial, system fonts), cliched color schemes (particularly purple gradients on white or dark backgrounds), predictable layouts and component patterns, and cookie-cutter design that lacks context-specific character. Use unique fonts, cohesive colors and themes, and animations for effects and micro-interactions.
</frontend_aesthetics>
```

The first sentence bans four things: tired fonts, cliched colors, predictable layouts and components, and cookie-cutter design. The second says what to use in their place. The directive works well next to a concrete design spec or a prompt that has the model propose options before building.